**I'd like to try the security check in Claude Code today. How do I get started, and can I tailor it?**

Anthropic gives two steps. First, update Claude Code to the latest version. Then run the command in Claude Code from your project directory:

```
/security-review
```

Claude will search the codebase for potential vulnerabilities and explain any issues it finds in detail. Tailoring is possible too: you can customize your own version of the `/security-review` command, and Anthropic's documentation describes how to do that.